**Is there a way to stop Claude Code from fetching web pages at all?**

Yes. Claude Code 2.1.285 added an environment variable named `CLAUDE_CODE_DISABLE_WEB_FETCH`, and its purpose is to turn off the WebFetch tool.

That release made a second, separate change to WebFetch that does not depend on the variable. It affects Team and Enterprise sessions, along with sessions where Claude Code can't determine which plan you signed in with. If the organization policy couldn't be loaded at startup, those sessions withhold WebFetch until the policy does load. So if WebFetch is missing early in such a session, the cause may be a policy that hasn't loaded yet, not the variable.